Before repeating a failed create call by hand, a Go developer should find out whether the resource already exists on the Claude API. Three failures leave that open: a server error, a connection lost after the request went out, and a timeout after the request went out. In each, the creation may have succeeded, and a blind second call could add a duplicate. The check matters for the create methods that the Anthropic Go SDK returns such errors from without retrying, `client.Beta.Agents.New()` included.